Lowering effort to `low` beat the elapsed-time changes on savings in Anthropic's measurements of Claude agents: it cut more time and more cost, but it lost more score as well. The elapsed-time changes are telling the agent that time matters and showing it the elapsed time on every request. For working code that applies both changes to a team of agents, use the Claude Cookbook recipe "Multi-agent teams under latency pressure and budgets".